Netlify Skills loads its skills on demand. The Claude Code plugin bundles 12 skill references about the Netlify platform, and each one is brought in when it is relevant. The plugin's marketplace listing says that this gives Claude precise guidance on modern Netlify patterns, APIs and best practices, across features such as edge functions, caching and forms.